**What are the routes to HIPAA-ready Claude API access, and can anything rule us out of all of them?**

Two routes exist, and they differ by which Business Associate Agreement (BAA) you sign. An eligible organization that can accept Anthropic's standard BAA enables HIPAA readiness directly in the Claude Console. An organization that requires a negotiated BAA works with its Anthropic account team.

One condition closes both routes: a record at Anthropic that the organization doesn't process protected health information (PHI). Anthropic adds that record when your company makes the confirmation in order to get Enterprise Frontier Safeguards (EFS) for the organization. Separately, the self-serve Console route isn't available to an organization that has a zero data retention (ZDR) arrangement.